# How to make Claude wait for a subagent's report in Claude Code

Sometimes the next step depends on what a subagent finds, for example a review that has to come back before you commit. Whether Claude can pause for that result depends on where Claude Code is running.

In `claude -p` and in the Agent SDK, no setup is needed: Claude can wait when it judges that waiting makes sense, or when you ask. In an interactive terminal session, in VS Code, and in desktop app sessions on your own machine, fork mode is on by default, and you turn it off to let Claude wait. (Disabling background tasks is the other route.)

1. Set the environment variable `CLAUDE_CODE_FORK_SUBAGENT` to `0`. One place to do that is `settings.json`:

   ```json
   {
     "env": {
       "CLAUDE_CODE_FORK_SUBAGENT": "0"
     }
   }
   ```

2. Start fresh. Run `claude` again from your shell, or open a new conversation in VS Code.

3. Say so when you need the result first:

   ```text
   run the reviewer subagent and wait for its report
   ```

A wait doesn't have to tie you down for its whole length. If the reviewer is taking a while and you would like to carry on, press **Ctrl+B** in the terminal. In VS Code, click **Run in background**.